Two graduate students disagree about an observatory's image-processing agent on the Claude API. One wants a single shell tool so that Claude can stack exposures, move files and launch scripts nobody has thought of yet. The other wants separate functions so that their code knows what is happening, especially when telescope time is booked.

They are describing the tradeoff between bash and dedicated tools, which is breadth against control. A bash tool lets Claude perform almost any action. The harness, meaning the code that handles Claude's tool calls, receives only an opaque command string with the same shape every time. A dedicated tool covers one action and gives the harness an action-specific hook with typed arguments. The students can use both: bash for the open-ended image work, and a dedicated booking tool whose date and target arguments the harness can read and act on.